**Q: What does the triage-nda skill check about the basic structure of an NDA?**

Agreement structure is the first screening criterion in the triage-nda skill of Anthropic's Legal plugin, and it has three parts. The skill identifies the type of non-disclosure agreement: mutual, unilateral (disclosing party) or unilateral (receiving party). It then asks whether that type is appropriate for the business relationship, giving the examples of a mutual NDA for exploratory discussions and a unilateral one for one-way disclosures. Finally, it confirms that the document is a standalone agreement, not a confidentiality section embedded in a larger commercial agreement.